**`putHeader` for the version worked fine in Java v2. What changed underneath?**

*Experienced with the Claude Java SDK, and I'd like the mechanism. Our interceptor code is untouched, yet it behaves differently on the release for API version `2026-10-21`.*

The order of operations moved. In v2, interceptors ran first and the backend added the default `anthropic-version` header afterward. In the Claude API Java SDK release for API version `2026-10-21`, the client adds that default before any interceptor runs, so the header is already on the request your code receives.

Because a value is already present, this code adds a second one:

```java
request.toBuilder()
    .putHeader("anthropic-version", version)
    .build();
```

Change `putHeader` to `replaceHeaders` with the same arguments, and the version your interceptor sets takes the place of the default.